**Words, taps or a long press: choosing a keyboard action**

Writing a file name into the focused field, tapping a shortcut, and keeping a key depressed are three distinct jobs in Claude API computer use with `computer_toolset_20260801`. Literal characters go through `type`. A tap of something like `"ctrl+s"`, `"Return"` or `"alt+Tab"`, once by default or up to 100 times via `repeat`, goes through `key`. A sustained press lasting `duration` seconds, 300 at most, goes through `hold_key`. Each of the three receives its string or key name in `text`.

```json
{ "name": "hold_key", "toolset_name": "computer", "input": { "text": "shift", "duration": 2 } }
```